The master service agreement (MSA) for a new IT supplier is done, and then Stefan's manager asks for a confidentiality agreement too. Stefan, a vendor coordinator, would normally open another template and enter the same names again.

Since Claude produced the MSA in Cowork, a workspace in Claude, Stefan can simply continue that session. With a follow-up prompt, Claude creates more documents from his templates using the same vendor details, including NDAs (non-disclosure agreements), SOWs (statements of work) and other vendor documents. He gives the template's path and says where the result belongs:

```
Also generate an NDA from our template at ~/Documents/Templates/NDA-Template.docx and save it in the same folder as the MSA.
```

Claude builds the NDA from that template and saves it next to the MSA.